**Finding out which tier a Claude API organization is in**

A developer who needs to know whether their Claude API organization has advanced, for example from Tier 1 to Tier 2, can look it up directly. The organization's usage tier, which its rate limit and monthly spend limit are based on, is displayed under Settings > Limits. Going to Settings and then Limits answers the question of which tier currently applies.